A deal that fell through, a shortage of people, or a bug or blocker that keeps a team from moving forward all have one thing in common: they slow the team down. When Claude writes a 3P update under the internal-comms skill in anthropics/skills, such items go in the section called Problems, which follows the Progress and Plans sections.